A dynamic workflow in Claude Code runs on an orchestration script that Claude itself writes dynamically. The script runs tens to hundreds of subagents in parallel within a single session, and Claude checks its work before anything reaches the user. Anthropic's claim for the feature, made in its May 28, 2026 announcement, is that work normally planned in quarters now finishes in days.